**Comparison: Account Audit and Automation Flows in Mailchimp Skills – Automations.app**

Two skills in the Mailchimp Skills – Automations.app plugin touch automation, but they approach it from different directions. One reviews an account and ranks its fixes, while the other plans flows.

| | `mailchimp-account-audit` | `mailchimp-automation-flows` |
|---|---|---|
| Action | Audits a Mailchimp account | Plans Mailchimp Marketing Automation Flows |
| Coverage | Audience, campaign, deliverability and automation | Welcome, onboarding, re-engagement and lifecycle messages |
| Result | Prioritized fixes | Plans with clear timing, branches and exit rules |

For the audit skill, automation is one of four areas under review. The listing says that it works from sanitized reports or user-provided settings, and it puts the fixes it identifies in order of priority. Someone who does not yet know whether the trouble lies in the audience, the campaigns, deliverability or automation has a reason to begin there.

Automation is the entire subject of the flows skill. A user who already knows that a welcome or re-engagement flow is needed can ask it for a plan that states when messages go out, where the flow branches and what rules cause a contact to exit.

Both skills belong to a set of 12 that the plugin offers through the Claude marketplace. The full set covers audience and consent, segmentation, email campaigns, automation flows, ecommerce, experiments, reporting and deliverability, along with Marketing API planning that the listing describes as read-only.